**Q: Our company gateway exposes the cloud provider's native API. Which settings make Claude Code talk to it that way?**

Set a pair of variables, with the base URL pointing at the gateway. For the Amazon Bedrock format:

```bash
export CLAUDE_CODE_USE_BEDROCK=1
export ANTHROPIC_BEDROCK_BASE_URL=https://gateway.example.com
```

For the format of Google Cloud's Agent Platform:

```bash
export CLAUDE_CODE_USE_VERTEX=1
export ANTHROPIC_VERTEX_BASE_URL=https://gateway.example.com
```

Replace the example address with your gateway's URL. Agent Platform is Google Cloud's Claude endpoint, formerly Vertex AI, and its variable names keep the `VERTEX` spelling. With either pair set, Claude Code uses that provider's model IDs, request fields, and defaults in the requests it sends to the gateway. On Bedrock, for instance, a model ID looks like `us.anthropic.claude-opus-4-8`.